For a bookshop's stock assistant written in C#, Lucía sketched a loop of her own: inspect each reply from Claude, spot a request to run a tool, run it, and post the answer back. She would prefer not to maintain it.

Her stock tools live on a Model Context Protocol (MCP) server, and the C# MCP client leaves that cycle to Microsoft.Extensions.AI. Calling `.UseFunctionInvocation()` configures the `IChatClient` for automatic tool (function) invocation:

```csharp
using var anthropicClient = new AnthropicClient(new() { ApiKey = builder.Configuration["ANTHROPIC_API_KEY"] })
    .AsIChatClient("claude-haiku-5-5")
    .AsBuilder()
    .UseFunctionInvocation()
    .Build();
```

Here `builder` is the host application builder whose configuration holds the API key. When `claude-haiku-5-5` asks for a tool, the client calls it on the MCP server and sends the result back to Claude. The tools themselves are supplied in `ChatOptions` as `Tools = [.. tools]`, using the result of `mcpClient.ListToolsAsync()`. The tutorial requires .NET 10.0 or higher.